Milestones for a conference's registration site are tracked through a custom `plan_board` tool. The agent fills the board immediately and asks a smarter model for strategy afterward, so the two plans disagree.

The order should be reversed. With the Claude API's advisor tool (beta, header `advisor-tool-2026-03-01`), an executor model gets a plan from a higher-intelligence advisor model. When the agent also exposes planner-like tools, a todo list tool for instance, the advisor call should come first so that its plan funnels into them.

Anthropic's suggested system prompt for coding tasks reinforces calling early. The developer supplies the remaining piece, a funnel-in sentence that points at this agent's own planner tools. One possible wording for the executor's system prompt:

```text
Call advisor before using plan_board, and build the milestones from the advisor's plan.
```

An agent with several planner tools would point the sentence at each of them.